The HubSpot case study published by Anthropic lists several organizational changes that came with Claude. HubSpot built hundreds of Claude projects across its teams so that context and best practices were centralized. Developer onboarding accelerated, which let new engineers ship to production faster. Customer success conversations also shifted, moving from a focus on the product to a focus on business outcomes.